On match day, a football fan site produces a recap for every fixture at the final whistle. When the Claude API says there are too many requests, the script pauses for a guessed five seconds, tries again and often fails again.

The wait doesn't have to be a guess. The Anthropic Python SDK raises `anthropic.RateLimitError` when a request is rate limited, and the exception carries the HTTP response as `e.response`. Its `retry-after` header gives the wait in seconds:

```python
import time
import anthropic

try:
    response = client.messages.create(...)
except anthropic.RateLimitError as e:
    retry_after = int(e.response.headers.get("retry-after", "60"))
    print(f"Rate limited. Retry after {retry_after}s.")
    time.sleep(retry_after)
```

The second argument to `get`, `"60"`, makes the script fall back to 60 seconds if the header is missing, and `int()` turns the value into a number before sleeping.